`scripts/compare.py` is the code-modernization plugin's script for comparing legacy outputs with the outputs of a rewritten module. The `modernize-transform` command has Claude run it on the list of output pairs when the legacy code can run locally:

```
python3 "${CLAUDE_PLUGIN_ROOT}/scripts/compare.py" analysis/$system/equivalence/cases.json --out analysis/$system/EQUIVALENCE.json
```

It reads `cases.json` and writes its result to `EQUIVALENCE.json`. The command is explicit about who rules on the outcome: "That script, not your judgment, decides same or different."